Two toolsets fit on a single agent in Claude Managed Agents (beta): the agent toolset, built with `BetaManagedAgentsAgentToolset20260401Params`, and an MCP toolset, built with `BetaManagedAgentsMcpToolsetParams`. A Java developer needs no second agent to combine them, because the Anthropic Java SDK lets `AgentCreateParams.builder()` take `.addTool(...)` once per toolset. In this fragment, `agentToolset` and `mcpToolset` are objects already built from those two classes, and `githubServer` is a built `BetaManagedAgentsUrlMcpServerParams`.

```java
AgentCreateParams.builder()
    .name("GitHub Assistant")
    .model(BetaManagedAgentsModel.of("claude-opus-5-6"))
    .addMcpServer(githubServer)
    .addTool(agentToolset)
    .addTool(mcpToolset)
    .build()
```